A Go toolchain offers a third way to get `ant`, the Claude Platform CLI, besides the curl script and Homebrew. The minimum Go version is 1.26.11. Afterward, check that `PATH` includes Go's binary directory; if it is missing, run `export PATH="$PATH:$(go env GOPATH)/bin"`, since that is where the executable is placed. The source install itself uses `go install`:

```bash
go install github.com/anthropics/anthropic-cli/v2/cmd/ant@latest
```